A payments product manager is following Anthropic's fraud-review agent notebook and reaches the point where signed payment mandates are checked. She has no background in cryptography and worries that she cannot follow the rest without it.

She can continue. The "Fraud Review Agent with MongoDB Atlas and Claude Managed Agents" cookbook keeps that work in `ap2_mandates.py`, a module of the `mongodb_on_cma` package in the claude-cookbooks repository. The module implements mandate signing and verification for AP2, the Agent Payments Protocol, using ES256 JWTs. The package's README calls it "a crypto black box": the notebook calls it through `verify_mandates` and acts on the verdict that comes back. To follow the agent's logic, she needs only to find the `verify_mandates` call in the notebook and read what happens with its verdict. The signing details stay in the imported module.